**Handing over the job and waiting for it**

A developer of a wedding-planning app has defined an agent and started a session for it. Now she needs to say "build a seating chart" and hold her worker until the job is finished.

In Claude Managed Agents (beta), work reaches a session as events, and progress returns on an event stream. The Python SDK pattern opens the stream, sends the task inside the `with` block, and then reads events:

```python
task = "Build a seating chart from the guest list."

with client.beta.sessions.events.stream(session.id) as stream:
    client.beta.sessions.events.send(
        session.id,
        events=[{"type": "user.message", "content": [{"type": "text", "text": task}]}],
    )
    for event in stream:
        if event.type == "session.status_idle":
            break
```

The task travels as a `user.message` event whose `content` holds a text block. A `session.status_idle` event means the agent has nothing more to do, so the worker can stop reading.